**Identifying a 400 from the connector requests list**

A client that gets HTTP status 400 while listing a Claude Enterprise organization's Connector Requests, the grouped requests that members make in claude.ai's connector directory, can inspect `error.details.error_code` in the response body. Apart from the general HTTP errors that any method may return, List Connector Requests in the Claude API's beta Connectors API has one code of its own in that field, `too_many_connector_requests`.